# The `anthropic_beta_agent` Resource in the Anthropic Terraform Provider

The Anthropic Terraform provider manages an Anthropic organization and its Claude Managed Agents resources as code. It is installed from the source address `anthropics/anthropic` and is in public beta, so breaking changes may require configuration updates. Its `anthropic_beta_agent` resource represents one Managed Agents `agent`.

The schema has three groups: required arguments, optional arguments and read-only attributes.

**Required arguments.** Only two must be set. `name` is a human-readable name for the agent, and `model` describes the model. Inside `model`, the `id` field is mandatory and names the model that powers the agent, for example `claude-opus-5-5`. Three further fields, `effort`, `inference_geo` and `speed`, may be added to the block. A minimal resource therefore looks like this:

```terraform
resource "anthropic_beta_agent" "example_beta_agent" {
  model = { id = "claude-opus-5-5" }
  name  = "My First Agent"
}
```

**Optional arguments.** Ten more arguments may be set: `betas`, `deletion_protection`, `description`, `execution_identity`, `mcp_servers`, `metadata`, `multiagent`, `skills`, `system` and `tools`. Of these, `system` holds the system prompt and `multiagent` holds the multiagent orchestration configuration.

**Read-only attributes.** Five values can be read but not set in the configuration. `id` identifies the resource. `created_at` and `updated_at` are timestamps in RFC 3339 format. `archived_at` records when the agent was archived and is null if it has not been. `version` is a number that begins at 1 and goes up when the agent is modified.